The `/ai-governance-legal:customize` skill in Anthropic's claude-for-legal repository tells Claude, when a user asks to turn off a guardrail, to explain what it protects against and confirm the user understands the trade-off. Most guardrails are adjustable. Three are structural and not to be removed: the `[review]` flag mechanism, which tells the user when legal judgment is needed rather than giving a confident wrong answer; source attribution tags on retrieved content; and `[verify]` tags on cited statutes and regulations.